To capture knowledge accumulated over years, certain teams at Ramp write skill files of their own that check for specific things in review. CTO Rahul Sengottuvelu described this to Boris Cherny on Office Hours, along with memories of items the company particularly wants looked for. Those memories are drawn on by the code review bot that Ramp built for itself on top of Inspect, the company's API for background agents.